A bakery owner who pays for flour, rent and wages every month looks at a headline that says her business has no costs and a perfect margin. Oddly, the bottom-line profit looks right.

This is Trap 2 in the QuickBooks report traps file of Anthropic's Small Business plugin. The QuickBooks profit-and-loss response carries a top-level summary that disagrees with its own rows. In the file's example, the rows showed `Expenses` totalling USD 984,590.63, while the summary showed `totalExpenses: 0`, `summaryBreakdown.expenses: 0`, `grossProfit` equal to total income, and `grossProfitMargin: 100`.

The bottom line survives because `netIncome` is computed from the real expense figure and is correct. The error therefore stays invisible unless a skill reads `totalExpenses`, `grossProfit` or `grossProfitMargin` directly. Skills are told to take expenses from the report rows or from `monthlyBreakdown`.